**Q: I used `.withResponse()` together with `stream: true` and `data` isn't a finished message. I thought it always parsed the body?**

Usually it does, but you hit one of two exceptions. In the Anthropic TypeScript SDK, `.withResponse()` returns the raw `Response` along with the data, and it normally reads and parses the body before returning:

```typescript
const { data: message, response: raw } = await client.messages
  .create({
    max_tokens: 1024,
    messages: [{ role: "user", content: "Hello, Claude" }],
    model: "claude-opus-5-6"
  })
  .withResponse();
console.log(raw.headers.get("X-My-Header"), message.content);
```

With `stream: true`, `data` is the unread stream, which you consume yourself. With a file download, `data` is the unread `Response`. For an error status, `.withResponse()` throws an `APIError`.